Suppose you want a coding assistant on Claude Managed Agents (beta) that runs `claude-opus-5-6` with its own system prompt and tools. The model, the system prompt and the tools all go on the agent object, along with its name. Java code collects these settings in a builder and hands the result to `client.beta().agents().create`. That builder comes from `AgentCreateParams`, which you import from `com.anthropic.models.beta.agents`.

```java
// toolset holds a BetaManagedAgentsAgentToolset20260401Params
var agent = client.beta().agents().create(AgentCreateParams.builder()
    .name("Coding Assistant")
    .model(BetaManagedAgentsModel.of("claude-opus-5-6"))
    .system("You are a helpful coding assistant.")
    .addTool(toolset)
    .build());
```